Most runs of Ingrid's inventory agent should use one AWS role, but the month-end run needs a different one. She is about to build a second copy of the agent only to swap the role.

One agent is enough in Claude Managed Agents on Amazon Bedrock (a beta API). The agent's `execution_identity` is the IAM role that a session of the agent can take when its create-session request names no role:

```json
{"type": "aws_role", "role_arn": "arn:aws:iam::111122223333:role/ExampleAgentRole"}
```

The field does not limit the roles of the agent's sessions, because a create-session request can name another role. Ingrid sets the everyday role on the agent and names the month-end role when she creates that session. The field is required in `POST /anthropic/v1/agents`: a missing or empty role gets a 400 error, and only a caller signed in as an IAM role can send one.